A `PreToolUse` hook that fails has two possible outcomes by default in Code Mode, the experimental Claude Code feature in which Claude makes tool calls from JavaScript. When the hook doesn't finish, the tool call is refused. When the hook fails in another way, the call can still run. Anyone who uses these hooks should check that both default behaviors are acceptable before turning Code Mode on.